Justin Steele, co-founder of the nonprofit prospecting platform Kindora, argues that the social impact sector has the most to gain from AI but has been the slowest to engage with it. In his view, people with "a little bit of computational thinking mindset" can build tools like his, which he develops with Claude Code. He said: "The people who are closest to the problem have the best solutions. This window won't be open forever."